A new key set from a self-hosted Claude Managed Agents deployment must go into Keycloak at once when Keycloak accepts that deployment's workload authorization grants. Replace the set in two places: the identity provider that represents the deployment, and the deployment's client. After that, click **Save** on the client's **Settings** tab. Without this last step, a removed key can keep working.